`--self-test` turns `drop_block_probe.py` into a three-request proof that the Claude API's preserved-thinking check is running. The check applies to models such as Claude Fable 5.1 and requires a replayed `thinking` block to match the conversation that produced it.

```
shared/preserved-thinking-migration/drop_block_probe.py --self-test
```

When the check is not active, the Python 3 script exits with a non-zero code. Give the path with the skill's base directory in front, and run it from the project directory.